**Q: I heard the algorithmic-art skill can cover a hundred versions of one artwork if you ask. True? And how do I move between versions normally?**

True. The seed navigation required by the algorithmic-art skill in the anthropics/skills repository includes generating 100 variations, seeds 1-100, when the user requests them. A seed is the number that determines a variation, and the skill requires that the same seed always produce identical output. For everyday browsing, the HTML artifact must display the current seed number and offer "Previous" and "Next" buttons to cycle through seeds, a "Random" button for a random seed, and an input field for jumping to a specific seed.